# Interview question with a model answer: trimming history for Claude Fable 5.2

**Question.** A support-ticket agent on Claude Fable 5.2 (Claude API, prompt caching on) has long conversations. A colleague lists three ideas: shorten old tool results in application code, delete thinking blocks from previous assistant turns, and clear stale tool results every few turns with context editing. Evaluate each.

**A strong answer.**

*Shortening old results.* Reject it. Claude Fable 5.2, like Claude Haiku 5.5, Claude Sonnet 5.5 and Claude Opus 5.5, has preserved thinking. Once the application alters an earlier turn, the thinking blocks that already follow are no longer valid, and a 400 error can result. Anthropic did test such a prune, which at each task boundary reduced any search result longer than 2,000 characters to a one-line extract, but on an earlier model that lacked preserved thinking.

*Deleting thinking blocks.* Reject this too. The request may fail, or it may cost more output tokens. Assistant turns go back exactly as received. The exception concerns turns kept after a compaction's summary, which follow their own rules on when thinking is returned and when it is removed.

*Frequent clearing.* Permitted but poorly tuned. Each clear costs a cache write, so clears belong in a few large batches. Expectations should also be modest: in Anthropic's issue-triage runs on that earlier model, context editing added 73% to the short run's cost and left the long run's cost unchanged.

**Follow-up to expect.** Asked what to use instead, name server-side compaction, which summarizes history without counting as a rewrite of a tool result.